**I assumed Claude Agent SDK sessions are stored on Anthropic's servers, so any of my machines could pick one up by ID. Is that right?**

That assumption is wrong. A resumable session in the Claude Agent SDK is disk-backed: the transcript is written to the local filesystem and is not kept on Anthropic's servers. It is durable across process restarts but not across machines.

Every run produces a session ID, found on `ResultMessage.session_id`, where `ResultMessage` is the last event of the run. Store that value and pass it through `resume` on the next run. In Python, with `messages` as the list of events collected from `receive_response()`:

```python
from claude_agent_sdk import ClaudeAgentOptions

session_id = messages[-1].session_id

# Next run: add your other options alongside resume
options = ClaudeAgentOptions(resume=session_id)
```